**Q: We deploy self-hosted Claude Managed Agents on Kubernetes with the Helm chart. How do I let threads grow larger before the server ends the session?**

Give the server more memory. By default, the event read limit (the most bytes of one thread's events that the server reads into memory) follows the container's memory limit. In your values for the server Helm chart, raise `server.resources.limits.memory` above its default of 6 GiB. That default corresponds to a 1 GiB read limit, and 10 GiB corresponds to 2 GiB.

If you have set `server.goMemLimit`, raise it as well. Then apply the change: run `helm upgrade` from the installed release's archive with every values file and `--set` value your servers use now, restart the servers, and check the rollout status.